**What's the right way to get schema-shaped JSON from Claude if I can't prefill?**

*We used to end the conversation with an `assistant` message holding the start of a JSON object. We're moving to Claude Sonnet 5.6, which rejects that. Should I just write "JSON only" in the prompt?*

Use structured outputs. This Claude API feature makes the response follow a schema that you provide, and it's set through `output_config.format` in the Messages API request. Remove the trailing `assistant` message (the prefill) so that `messages` ends with a `user` message.

Describing a format in the system prompt is the approach for formats other than schema-following JSON. Such an instruction doesn't guarantee how the response starts, so for JSON with a known schema, structured outputs are the matching tool.